Mei's agent gathers recipe and pricing data for a catering business. She added a step asking Claude to condense the long conversation, then routed the response through the same handler as every other reply. She also assumed that a summary would always be there.

Both assumptions need fixing. With server-side compaction, a beta feature of the Claude API enabled by the header `compact-2026-09-04`, a request that includes the `compaction` setting is answered with one compaction block instead of a normal reply. The block contains the summary in plain text, and it is meant to replace the older messages.

A summary doesn't always come back, so Mei's code should check `stop_reason` before using the block. The value `"compaction"` means the block can be used. With any other value, her code must not swap out the history yet.